"Generated without the Learning Commons KG. Standard text, prerequisite grounding, and misconceptions reflect general best practice." This footer on a Social Studies teacher plan signals that the Learning Commons Knowledge Graph, the connector that provides state academic standards, was not connected while the plan was produced. A missing connection does not halt the work: Claude is directed to carry on using its best knowledge and to disclose the situation with that wording. The instruction is found in `k12-lesson-differentiation`, Anthropic's skill for making below-, at- and above-proficiency versions of an existing lesson.